**You're signed in** is the message that the Claude for Microsoft 365 pane shows when a Claude for Government user returns to it after approving sign-in in the browser. Selecting **Continue** then opens Claude. On a user's first sign-in, the pane shows a short welcome and a notice to acknowledge before the chat box appears. The add-in is in early access in Claude for Government.